**Which line item should I look at to understand why Claude Opus 5.5 is priced below Claude Opus 5? And is it the same story for Claude Fable 5.1?**

Look at cache reads, the input tokens billed when a request reuses a prompt stored by prompt caching. Claude Opus 5.5's token prices are lower than Claude Opus 5's, and the cut is largest for cache reads. Claude Fable 5.1 follows a similar pattern. In Anthropic's upgrade comparison on a 478-problem SWE-bench Pro coding subset, the frontier tier gained through price, and most of Fable 5.1's measured saving came from its lower cache-read price. Those runs were priced as a customer is metered, with each request's prior prompt counted as a cache read.